After adding `cache_control` to the style guide that a newsroom's copy-editing tool sends as its system prompt, the developer can't tell whether anything changed. He has been timing requests with a stopwatch script and guessing from the results.

The Claude API response carries the evidence directly. With the Anthropic Ruby SDK, prompt cache hits are verified through two fields on the message's `usage` object: `cache_creation_input_tokens`, for tokens written to the cache, and `cache_read_input_tokens`, for tokens read from it.

```ruby
message = client.messages.create(
  model: :"claude-opus-5-6",
  max_tokens: 16000,
  system_: [
    { type: "text", text: style_guide, cache_control: { type: "ephemeral" } }
  ],
  messages: [{ role: "user", content: article }]
)

puts message.usage.cache_creation_input_tokens
puts message.usage.cache_read_input_tokens
```

Logging both numbers over repeated requests shows whether the style guide is being read back from the cache.